**Reusing a session's agent reference for scheduled runs**

Any agent reference valid for creating a Claude Managed Agents session (beta header `managed-agents-2026-04-01`) is also valid for scheduled work: a string ID, `{type: "agent", id, version}`, or the `agent_with_overrides` object. That reference and an `environment_id` are the two mandatory inputs. Beside them go a `name`, an `async_tools` setting such as `{"type": "enabled"}`, the `initial_events` to send, and a `schedule`. The request that bundles these fields is CreateDeployment.

```json
"agent": { "type": "agent", "id": "agent_def456", "version": 4 },
"environment_id": "env_abc123",
"async_tools": { "type": "enabled" }
```